**Java 17 and a JDK for the Claude Code Java language server**

A JDK (Java Development Kit) at version 17 or later is the prerequisite for using Eclipse JDT.LS as the Java language server in Claude Code. A machine that has only a JRE (Java Runtime Environment) does not meet the condition, and neither does one with a Java version older than 17. This requirement belongs to jdtls-lsp, the plugin in Anthropic's `claude-plugins-official` GitHub repository.